A game studio is moving its dialogue generator to Claude Fable 5.2 on Amazon Bedrock. The lead developer ticked off every needed capability against Bedrock's general support list and considers the planning finished.

That list answers the wrong question for this model. Amazon Bedrock serves Claude Fable 5.2 and Claude Mythos 5.2 on the `bedrock-runtime` endpoint only, so a feature being available on Bedrock in general does not settle whether these two models have it. What counts is the set of features that `bedrock-runtime` lacks, which the documentation page for that endpoint lists.

The developer should target `bedrock-runtime` and redo the check against that endpoint's page. Automatic prompt caching is one known gap: it is generally available on Bedrock, yet top-level `cache_control` returns a 400 error on `bedrock-runtime`.